Partial proofs are reportable but do not count as an answer. A worker that handles only a sub-class of objects or a sub-range of parameters should pass that along when nothing more was found, yet the question stays unanswered. The judge has to say this outright in the task it writes for the missing statement, the last unproved link to the goal. The requirement is part of the Closing rule in the math-proof plugin's `/math-proof:siege` skill.